Adam Ward, a field marketer at Anthropic, summed up his Claude Code sales digest in an article on August 24, 2026. Claude, he said, automated a manual process that used to take him hours each Sunday. He added that he and his team had gained "something much better than time," namely output that is now more personal, more useful and more measurable.